**I was planning to put the environment key in each session container so the worker can fetch memory stores. That's the credential it needs, right?**

No. In self-hosted Claude Managed Agents, `EnvironmentWorker` downloads a session's memory stores with the per-session `secret` that arrives on the work item. `handle_item()` picks it up from the `ANTHROPIC_WORK_SECRET` environment variable. You can also hand it over explicitly: `work_secret=` in Python, `workSecret` in TypeScript, `WorkSecret` in Go.

Keep `ANTHROPIC_ENVIRONMENT_KEY` out of the container, because it opens every session in the environment. Running on the secret alone needs Python SDK 1.5.0, TypeScript SDK 0.125.0 or Go SDK 1.72.0, or later. Pass the secret only to the sandbox serving that session, and never log it.